An empty pair of fields on a Claude refusal, with `fallback_credit_token` and `fallback_has_prefill_claim` each set to `null`, is what a model without fallback credit support produces. The model ID is therefore worth checking. Two Sonnet models (`claude-sonnet-5-5`, `claude-sonnet-5-6`), three Opus models (`claude-opus-5`, `claude-opus-5-5`, `claude-opus-5-6`), two Mythos models (`claude-mythos-5-1`, `claude-mythos-5-2`) and three Fable models (`claude-fable-5`, `claude-fable-5-1`, `claude-fable-5-2`) support fallback credit redemption, the Claude Platform beta in which a retry on a fallback model redeems a refusal's token.